The `/mcp` command in Claude Code is how a user verifies the Medidata connector after connecting Medidata in Claude, signing in to Claude Code with the same account, and restarting.

```
/mcp
```

The connector should appear in the claude.ai section of the list. If it isn't shown, the user selects "Show unused connectors" at the end of that claude.ai section.